**What does a full round trip look like when Claude fixes a file with the text editor tool?**

On the Claude API, a session with the text editor tool (`str_replace_based_edit_tool`) has six steps, alternating between your application and Claude:

1. You send a Messages API request with the tool and a prompt, such as asking for a syntax error to be fixed.
2. Claude replies with a `view` command in a `tool_use` block to inspect a file or directory.
3. Your application runs the command and returns a `tool_result` block in a new `user` message.
4. Claude may then request a change, for example with `str_replace` or `insert`.
5. Your application performs the edit and reports the result.
6. Claude gives a complete explanation of what it found and what it changed.